**If we use Claude Tag instead of our own bot, can we still tailor it, or do we have to code memory ourselves?**

You can tailor it without building those pieces. Claude Tag, Anthropic's hosted Slack app, has three customization features built in: custom instructions, channel memory and routines. Channel memory, for instance, holds the instructions Claude keeps for one Slack channel and reads in every session there, and you add to it with a message:

```text
@Claude remember for this channel: reports go out as tables
```

A Slack bot built on the Claude API starts from a different place. It has only the tools and memory your team codes into it.